An operations engineer triages a long queue of incoming bug reports. His current method is to ask several agents for opinions, paste their answers into a spreadsheet, drop the weak ones by hand, and send the rest to another agent for a second look.

That hand-run glue is what a dynamic workflow in Claude Code (CLI v2.1.154 or later) replaces. A dynamic workflow is a JavaScript script that Claude writes and a background runtime executes. The script spawns subagents, either in parallel or in stages, and keeps what they return in variables. The logic that connects the steps is plain code: filtering, loops and verification passes.

For his queue, one stage can examine the reports in parallel, code can filter the results, and a later stage can verify what remains. The extra agents raise token use substantially compared with a single agent.